Shoppers using a wardrobe-styling assistant begin with two jacket photos, then add more clothes as the chat goes on. To be safe, the developer copies every previous photo into each new message, so the same jackets appear again and again.

The Claude API does not need those duplicates. In a multi-turn conversation, Claude can access every image from earlier turns, which travel in the conversation history that each request resends. New pictures go into a later `user` turn in the same form as the first ones: a text label, then an `image` block. With a model such as Claude Opus 5.6, the new turn holds only the new photo and a question that points back. This Python dictionary shows one, where `image3_data` is base64-encoded JPEG data:

```python
new_turn = {
    "role": "user",
    "content": [
        {"type": "text", "text": "Image 3:"},
        {
            "type": "image",
            "source": {
                "type": "base64",
                "media_type": "image/jpeg",
                "data": image3_data,
            },
        },
        {"type": "text", "text": "Is this similar to the first two?"},
    ],
}
```